After a wave of scraping, an online shop's owner switched on strict protection that makes visitors pass a browser challenge. Weeks later her contractor tries to publish the shop's MCP server, and the domain check fails every time.

The contractor is using HTTP authentication for the official MCP Registry (in preview), in which the Registry fetches `/.well-known/mcp-registry-auth` during `mcp-publisher login http`. That fetch is a plain HTTPS request from cloud infrastructure, not a browser on a residential network. A WAF (web application firewall), bot-management rule or "under attack" rule that challenges or blocks non-browser clients is one of the usual reasons verification fails.

The fix has three steps. Allow plain HTTPS clients through for `/.well-known/mcp-registry-auth`, serve that path without redirects, and then retry the login.